**IPv6-only host OK for an Inference hooks endpoint?**

No. The host of an Inference hooks endpoint, meaning the server Anthropic calls for allow or deny verdicts in a Claude Enterprise organization, must have an IPv4 address. A dual-stack host is acceptable, but Anthropic uses the IPv4 address even when IPv6 addresses also exist, so make sure your server answers over IPv4. Two URL forms are refused outright: one whose host is `localhost`, and one whose host is an IPv6 address. Give the host a publicly routable IPv4 address before your administrator configures the URL.